**Q: All my tasks still pass after the fold, so there's nothing else to check, is there?**

There is: Anthropic's single-agent-loop skill (single-agent-loop-kit repository) says to read routes as well as scores after every change, because a task can keep passing while it goes through an extra agent. Look at "Paths that changed" in the `compare.py` output. Pass `--exclude` for the main agent and for the agent being removed, so only unintended moves remain, and open those tasks' traces. Report each moved route with its cost in model calls and tokens, and say whether the unchanged system does the same from rep to rep. If "Paths that changed" is missing because the rows do not record which agents ran, state that routes were not checked.